**Five mistakes that derail an MCP tunnel domain or ID fix**

These errors apply to correcting a wrong domain or ID that setup stored on a Claude Enterprise MCP tunnel install.

**1. Deploying right after the edit.** The steps have a set order. Wrong values are changed first and left undeployed. Credentials for the correct tunnel follow, when the install needs them. Deployment comes at the end.

**2. Editing while Argo CD automated sync is on.** Automated sync pushes each edit out immediately, which breaks that order. Switch it off before changing anything. Argo CD installs also write down the current `setup.skip` value and then set it to `false`.

**3. Looking for tool-specific steps that don't exist.** Installs made with Argo CD or `kubectl apply`, Kustomize among them, use the Helm instructions at any point where their own tool has none. In the Helm values, the fields to correct are `tunnel.domain` and `tunnel.id`.

**4. Pasting Helm commands without checking the name.** The Helm commands assume `values.yaml` and the name `mcp-tunnel` unless a step says otherwise. An install with a different install name puts that name in place of `mcp-tunnel` in all steps and commands, including those of related procedures that the correction sends you to.

**5. Storing connect tokens that aren't due.** Where the correct tunnel's page in claude.ai already lists the install's connect token, the storing step is skipped. Where it doesn't, an Owner provides a new token from that page. On Docker Compose, an added host doesn't store its new token along with the first host. It waits for the later step that asks for it.